**Irreversible choices in Enterprise Frontier Safeguards setup on Claude Platform**

Enterprise Frontier Safeguards (EFS) setup on Claude Platform includes choices that a customer can't reverse on its own. Examples are linking a Claude organization to the company in the Verification Portal, selecting **Customer use** for an organization, and accepting the EFS terms. Since no self-service undo exists for these, a company should plan them before it begins the setup prompts. EFS is in beta.